# Planning Worksheet: How Many Workspaces, and on Which Platform?

A company sells an invoicing product in which each customer (tenant) uploads custom Agent Skills, the folders of instructions and scripts that extend Claude, through the Skills API. This worksheet sizes the workspace layout before launch.

**Step 1: Fix the unit.** The workspace is the isolation boundary for custom Skills. Allocate one per tenant, which gives each tenant's Skills hard isolation from all the others.

**Step 2: Count against the ceiling.** An organization can have up to 1,000 workspaces by default.

| Forecast | Tenants | Within the default? |
|---|---|---|
| Launch | 220 | Yes |
| Year two | 870 | Yes |
| Year three | 1,400 | No |

The year-three figure calls for a conversation with the account team, which handles requests for more workspaces for tenant isolation.

**Step 3: Check who controls workspace access.** On two platforms the cloud provider's IAM (identity and access management) does, and their access rules need a review before the design can be trusted.

- *Claude Platform on AWS:* an IAM policy can name a specific workspace and either grant or deny access to it.
- *Claude Models on Google Cloud (Anthropic managed):* an IAM role covers all workspaces in the Google Cloud project. Workspaces inside one project place no limit on who can read, use or manage their resources.

**Step 4: Record the result.** On AWS, the team can write policies that refer to individual tenant workspaces. On Google Cloud, placing 220 tenant workspaces in one project would leave their custom Skills unseparated, whatever the count in Step 2 says.